The Within MCP is the connection that the Within plugin, listed in the Claude marketplace, makes to a user's Within workspace. Once connected, the user can query the organization's processes and explore the process index knowledge graph. That graph links processes to the systems and teams associated with them.